**Reasoning across model switches: Claude Fable 5.2 and Claude Mythos 5.2**

Claude's reasoning travels through a Claude API conversation as thinking blocks in the assistant turns. When a conversation changes models partway, the new model keeps that reasoning only if it can read the blocks. For Claude Fable 5.2, readability depends on the direction of the switch.

The adjacent versions show the asymmetry most clearly. Going from Claude Fable 5.1 up to Claude Fable 5.2 preserves the reasoning so far. Going back loses whatever reasoning Claude Fable 5.2 contributed, since its thinking blocks are unreadable to Claude Fable 5.1.

Inbound switches are generally safe. Reasoning from most models survives a move to Claude Fable 5.2 or Claude Mythos 5.2, and it also survives a move between those two. The exceptions are Claude Opus 5.6 and Claude Sonnet 5.6, whose reasoning is dropped on a switch to either model.

Outbound switches are the restrictive case. Apart from the two models themselves, only Claude Opus 5.6 keeps reasoning written by Claude Fable 5.2 or Claude Mythos 5.2. For a turn on any other model, the API removes it, and this includes a retry on one of Claude Fable 5.2's permitted fallback targets.

None of this calls for filtering on the client. When you switch models and back, keep sending the whole conversation. The API removes the blocks that the current model can't read, leaves them off the bill, and completes the request. To see the removals, send the `thinking-binding-controls-2026-08-01` beta header, and the response lists each dropped block in `input_transformations`. That field is named `inputTransformations` in Java and PHP, and `InputTransformations` in C# and Go.